**Comparison: stages and workshops at Code w/ Claude 2026 Tokyo**

Sessions on the Code w/ Claude 2026 Tokyo agenda belonged to the Founder stage, the Builder stage or the workshop track. The table compares the three using entries from the agenda.

| Track | Example session | Speakers' organizations | Slot (Japan Standard Time) |
|---|---|---|---|
| Founder stage | "Building AI-native across industries with NTT, Mizuho and Mercari" | NTT Inc, Mizuho Financial Group, Inc., Mercari | 10:00–10:30 |
| Builder stage | "What happens when domain experts can finally build" | University of Queensland | 10:00–10:30 |
| Workshop | "How we Claude Code" | Anthropic | 10:00–10:45 |

All three examples began at 10:00, so the tracks ran in parallel at that hour. The two stage sessions were allotted 30 minutes, while the workshop had 45.

Anthropic staff led other workshops as well: "Ship your first Managed Agent" (Koki Yoshida), "Agents that remember" (Sam Jiang) and "Agent Battle: Mine the most diamonds in 45 minutes" (Liam Plambeck). Each of these also had a 45-minute slot. The Founder stage session in the table, by contrast, brought together speakers from three outside companies.

Demos and office hours sat outside the three tracks and continued all day. A demo was something to drop in on between sessions, whereas a place in office hours had to be arranged by signing up ahead of time.